A developer supporting a finance team wants to know exactly which call pulls the list of ledger-versus-chain mismatches, so he can check the parameters when results look off.

The tres-recon-gaps skill in the TRES Finance plugin for Claude Code uses the TRES Finance GraphQL query `reconciliation`. It always passes the `endDate` confirmed with the user, since reconciliation results are tied to a single date, and it fetches up to 200 rows at a time. A shortened form of the query looks like this:

```graphql
query GetReconciliationGaps($limit: Int, $offset: Int, $endDate: Date) {
  reconciliation(limit: $limit, offset: $offset, endDate: $endDate) {
    totalCount
    results {
      id
      gap
    }
  }
}
```

The variables are:

```json
{"limit": 200, "offset": 0, "endDate": "<confirmed-date>"}
```

The date goes in as ISO `YYYY-MM-DD`.